**Fields of a client tool definition in the Claude Messages API (beta)**

A client tool definition in the `tools` array of `POST /v1/messages` describes a tool that the caller runs. `name` identifies the tool. `description` is optional but strongly recommended. `input_schema` is a JSON Schema (draft 2020-12) for the `input` that the model produces in `tool_use` output blocks.

```json
{
  "name": "get_stock_price",
  "description": "Get the current stock price for a given ticker symbol.",
  "input_schema": {
    "type": "object",
    "properties": {
      "ticker": {
        "type": "string",
        "description": "The stock ticker symbol, e.g. AAPL for Apple Inc."
      }
    },
    "required": ["ticker"]
  }
}
```